**Limiting models and effort for one team in Claude Enterprise**

By default, a new custom role in a Claude Enterprise organization has access to all models the organization has enabled, faces no cap on effort level, and opens conversations on the organization default model. An admin who wants something narrower for a team can restrict the model list, set a maximum effort level for each model, or pick a different starting model. All three controls are optional and are found on the role's Models tab, beside the Connectors tab in Organization settings > Roles.